# Questions and answers: what is fixed and what is optional in the competitive-analysis skill

These answers describe the competitive-analysis skill in Anthropic's anthropics/financial-services repository, which instructs Claude on building competitive landscape decks.

**Which user instructions are never relaxed?**
Titles and section names stay exact when the user gives them. A requested chart is a chart and a requested table is a table. Every listed competitor and data point appears, and specified values are kept exact. Two layout rules also always hold: titles fit without overflow, and nothing overlaps.

**Where is there room for judgment?**
Creative titles, the type of visualization, the number of competitors and rounding are decided case by case when the user hasn't specified them. The number of competitor categories and the dimensions to compare are also case-by-case.

**Can a comparison cell show only a rating?**
No. Step 7 compares companies on dimensions such as scale, growth and margins, and each cell pairs a three-dot rating with the real number, as in the sample cell "●●○ $45B".

**What goes into strategic context?**
Step 8 covers M&A (merger and acquisition) transactions, including multiples and rationale, along with partnership trends, capital raising patterns and regulatory developments. The file `references/schemas.md` holds the M&A transaction table format.

**Does every deck include scenarios?**
Only investment contexts do, and the table is skipped if Phase 1, the initial scoping with the user, ruled it out. The skill's sample gives bull 30% (market share gains, margin expansion), base 50% (current trajectory continues) and bear 20% (competitive pressure, margin compression).

**What must the synthesis always contain?**
Step 9 requires hard-to-replicate durable advantages mapped to moat categories, hard-to-fix structural vulnerabilities, and current state versus trajectory.